A hobbyist automating his home-lab scripts wrote a plain one-argument function to run whenever his Claude Code agent uses a tool. His type checker rejects it, and he is unsure what shape is expected.

The Python Agent SDK defines that shape as `HookCallback`:

```python
HookCallback = Callable[[HookInput, str | None, HookContext], Awaitable[HookJSONOutput]]
```

The function takes three arguments. `input` is the strongly typed hook input, whose type depends on `hook_event_name`. `tool_use_id` is an optional tool use identifier for tool-related hooks, so it may be `None`. `context` is a `HookContext` with additional information. The return value is an awaitable `HookJSONOutput`, which an `async def` function provides:

```python
async def log_tool(
    input: HookInput, tool_use_id: str | None, context: HookContext
) -> HookJSONOutput:
    ...
```